The Valuation Reviewer managed-agent template in Anthropic's anthropics/financial-services repository is deployed from its own directory, `managed-agent-cookbooks/valuation-reviewer`. Two environment variables are exported first, `ANTHROPIC_API_KEY` and `PORTFOLIO_MCP_URL`, and then the deploy script is run with the slug `valuation-reviewer`:

```bash
export ANTHROPIC_API_KEY=sk-ant-...
export PORTFOLIO_MCP_URL=...
../../scripts/deploy-managed-agent.sh valuation-reviewer
```

The relative path `../../scripts/` climbs two levels from the template's directory to reach the repository's `scripts` folder.